**Q: So I've got a handful of prompts that all use the same model and settings, and I'd hate to paste the builder code for each. Is there a tidy way to make them one Claude Message Batch in Rust?**

Put them in an array of `(id, prompt)` pairs and call `.map` on it, producing one `BatchCreateRequest` per pair. The mapped result goes straight to `create` in the Anthropic Rust SDK:

```rust
let requests = [("request-1", "Summarize Hamlet"), ("request-2", "Summarize Macbeth")].map(|(id, prompt)| {
    let params = BatchCreateRequestParams::builder()
        .model("claude-opus-5-6")
        .messages([MessageParam::user(prompt)])
        .max_tokens(16000)
        .build();
    BatchCreateRequest::builder().custom_id(id).params(params).build()
});
let batch = client.messages().batches().create(requests).await?;
```

The closure writes the shared settings once, while each pair supplies its own `custom_id` and user message. That single `create` call submits both prompts as one batch.